**Decision guide: are you ready to attach a CMEK key on Claude Platform on AWS?**

Attaching a customer-managed encryption key (CMEK), an AWS KMS key from your own account, to a workspace on Claude Platform on AWS has permanent effects. Answer three questions first.

*Is this the key the workspace should keep?* The attachment is irreversible. Once attached, the key can be neither detached from the workspace nor swapped for another. If the choice of key is still open, wait.

*Can you keep the key from being deleted?* Deleting the key leaves Anthropic unable to recover the data it protects. Make sure that everyone able to delete keys in the AWS account knows which key this is.

*Do you accept Access Transparency on this workspace?* Attaching a key switches on Access Transparency for the workspace if it is not on already, and there is no way to switch it off afterward.

With three yes answers, go ahead in the Claude Console:

1. On the Data retention page, pick the workspace in the dropdown menu at the top.
2. Choose the key under **Encryption key** and click **Save**.
3. Tick the checkbox stating that you have read the CMEK documentation, and click **Confirm**.

The message **Workspace settings updated.** appears when the change is saved.